**Q: When the tres-report-analyzer skill summarizes a TRES report, it leads with the portfolio totals, right?**

Not quite. This skill in the TRES Finance plugin for Claude Code has Claude rank findings by importance, and headline totals come second. After a one-line identification of the report and its period, the order is:

1. Red flags, if the report has any
2. Key metrics
3. Notable items
4. Action items, if there are any

Red flags take the top slot, so the totals would follow the opening line directly only when there are no red flags to report. The first and last categories are marked "if any," while key metrics and notable items carry no such condition.